**Q: Claude Code flagged a PowerShell command with `could not fully check your permission rules`. What am I supposed to do with that?**

Claude Code doesn't auto-approve PowerShell commands that carry the `could not fully check your permission rules` flag. They are among the actions left out of automatic approval in every permission mode, so changing to a more permissive mode is not the fix.

Your next step depends on what Claude Code did with the command:

- If it shows a permission prompt, read the command and approve it if you trust it.
- If Claude Code denies the command, ask Claude to reword it.